Deleting a branch or changing a tag through a push is never possible for an agent on a self-hosted Claude Managed Agents server; any push that removes a branch or alters a non-branch reference is refused. Ordinary branch pushes need explicit permission. To let agents write to a whole group of branches, list an entry under `refs/heads/` that ends in `/`, and to permit a single branch, list it without the slash. These entries go in `git.allowed_push_refs`, whose environment variable is `CMA_GIT__ALLOWED_PUSH_REFS`. Leaving it unset blocks all pushes.